**My script polls the Admin API until `status.type` is `draining`, then marks the bucket as quiet. Good enough?**

No. An Enterprise Frontier Safeguards (EFS, in beta) customer-owned bucket becomes `draining` (**Draining** in the Claude Console) after the last workspace is detached, but the status can show early and has no end date. It doesn't tell you that writes have stopped.

Check the Google Cloud bucket directly. Send test requests with no sensitive data from each workspace that used it, and list `slab/`, where Sealed Safety Data arrives, using your own bucket name and Anthropic organization ID:

```bash
gcloud storage ls --recursive --long gs://acme-claude-retention/8a3f2c1e-5b7d-4e9a-a1c6-2f4e8d0b7c35/safeguards-data/slab/
```

Repeat the listing until no new objects arrive.